**My custom tool is slow. What happens if the workflow run finishes before I send the result back?**

The call is void. In Claude Managed Agents (beta), once a dynamic workflow run ends, or finishes with one of its threads, any call from that thread that was still waiting on your client no longer counts. The server writes no result for it, and it can reject your late tool result with a 400, so expect that error in your handler.

Late tool confirmations behave differently: they return 200, and that status doesn't mean the tool ran.

Don't treat an interrupt the same way. After a `user.interrupt`, a run thread's call might still be waiting on you and should be answered.